A deploy script at an online chess club has a tempting patch under review: when Helm complains about a digest, parse the value from the error and retry with it. The script installs the software that connects Claude to the club's tournament server.

Reject the patch. With MCP tunnels in Claude Enterprise, the registry digest printed in `chart reference digest mismatch` can belong to a replaced chart, so it never goes into your command. Compare the chart version and digest in the command with your own records or with the MCP tunnel releases page, and correct whichever is wrong.

If both turn out to be right, contact your Anthropic account team. Should a change be urgent while you wait, remove `:<chart-version>` from the chart address and keep the digest that you verified.